"I don't have enough information to confidently assess this." is a sentence a developer can hand to Claude for use when it is unsure or when its input falls short. Take an analysis of the potential acquisition of AcmeCo by ExampleCorp, covering financial projections, integration risks and regulatory hurdles: if the report lacks necessary information, the prompt tells Claude to answer with that sentence. Stating the option explicitly can cut false information drastically. The strategy is known as allowing Claude to say "I don't know," and it reduces hallucinations (factually wrong output) without eliminating them.